A developer building a programming helper on the Claude API in TypeScript has two kinds of text to send: the role that Claude should hold, and the question that the user typed. The question, such as "How do I read a JSON file?", is a user entry in `messages`. The role is a string placed outside that array, beside `model` and `max_tokens`, in the top-level field named `system`.

```typescript
const response = await client.messages.create({
  model: "claude-opus-5-6",
  max_tokens: 16000,
  messages: [{ role: "user", content: "How do I read a JSON file?" }],
  system: "You are a helpful coding assistant. Always provide examples in Python.",
});
```